**Worked example: the five oldest user profiles on Claude Platform on AWS**

A developer on Claude Platform on AWS wants to see the first five user profiles created in her organization. The List User Profiles endpoint, `GET /v1/user_profiles`, has two sorting parameters. `order_by` picks the field, either `created_at` or `name`, and already defaults to `created_at`. `order` picks the direction and defaults to `desc`, newest first, so she changes it to `asc` and adds `limit=5`.

On AWS the request goes to a regional host and is signed with AWS SigV4:

```bash
curl "https://aws-external-anthropic.$AWS_REGION.api.aws/v1/user_profiles?limit=5&order=asc" \
    -H 'anthropic-version: 2026-10-21' \
    --aws-sigv4 "aws:amz:$AWS_REGION:aws-external-anthropic" \
    --user "$AWS_ACCESS_KEY_ID:$AWS_SECRET_ACCESS_KEY" \
    -H "x-amz-security-token: $AWS_SESSION_TOKEN" \
    -H "anthropic-workspace-id: $ANTHROPIC_AWS_WORKSPACE_ID"
```

The profiles arrive in the `data` array. An example profile, trimmed to six fields, looks like this:

```json
{
  "id": "uprof_011CZkZCu8hGbp5mYRQgUmz9",
  "type": "user_profile",
  "access_type": "application",
  "name": "Example User",
  "created_at": "2026-03-15T10:00:00Z",
  "updated_at": "2026-03-15T10:00:00Z"
}
```

The `uprof_` prefix marks the identifier, and `created_at` is the value that determined the order. The full example profile also carries `metadata`, `enforcement_actions`, `enforcement_status`, `external_user_details` and `programs`.

Had she added `order_by=name`, the same `order=asc` would have meant names in ascending order, and `desc` names in descending order. That comparison disregards case for ASCII letters, and profiles lacking a name sort to the end whichever direction is chosen.